A platform engineer joins an agency team and brings along her Claude Code configuration from an earlier project, with entries for `awsAuthRefresh` and `otelHeadersHelper`. After she logs in with her agency account, neither entry does anything, and she considers moving them to another settings file.

Moving them will not help. After a gateway sign-in to Claude for Government, where Claude Code is in early access, the organization's settings turn off six Claude Code settings wherever they are set:

- `apiKeyHelper`
- `proxyAuthHelper`
- `awsAuthRefresh`
- `awsCredentialExport`
- `gcpAuthRefresh`
- `otelHeadersHelper`

A leftover `apiKeyHelper` in a user's settings can also cause trouble earlier: before sign-in, Claude Code exits with `Administrator policy requires a Cloud gateway sign-in on this machine`, and removing that entry is the fix. An agency whose proxy needs `proxyAuthHelper` should raise it with its Anthropic representative before deploying.